A beekeeping co-op's harvest tracker is a small Flask site. Its maintainer wants forged agent callbacks refused with a clear error instead of crashing the route, and doesn't know which exception to catch.

For Claude Managed Agents webhooks (beta; Claude API and Claude Platform on AWS), the Python SDK's `unwrap()` raises when the signature is invalid or the payload is more than 5 minutes old. The exception class lives in `standardwebhooks`, installed with `pip install "anthropic[webhooks]"`. The client reads the endpoint's `whsec_` secret from the `ANTHROPIC_WEBHOOK_SIGNING_KEY` environment variable.

```python
from flask import Flask, request
import anthropic
import standardwebhooks

client = anthropic.Anthropic()
app = Flask(__name__)


@app.route("/webhook", methods=["POST"])
def webhook():
    try:
        event = client.beta.webhooks.unwrap(
            request.get_data(as_text=True),
            headers=dict(request.headers),
        )
    except standardwebhooks.WebhookVerificationError:
        return "invalid signature", 400

    print(event.data.type, event.data.id)
    return "", 200
```

A failed check gets a 400 response, and a verified event is acknowledged with 200.